An agent in a Claude Managed Agents session may stop to wait for a tool permission approval or for the user's next message. The event stream labels that state `session.status_idle`, but a webhook subscription (beta) uses `session.status_idled`, with a final "d". When the agent starts running, which happens on every transition into `running`, the stream says `session.status_running` while the webhook is named `session.status_run_started`. Some session events are spelled differently in the two channels.